**In the Anthropic Python SDK, can I overwrite my history as soon as the summarize call returns?**

Check `stop_reason` first. In keep-tail compaction (a Claude API beta that summarizes older turns and keeps recent ones verbatim), the history is replaced only when `stop_reason` equals `"compaction"`:

```python
split = -2 * KEEP_TURNS
older, recent = history[:split], history[split:]
summary = client.beta.messages.create(
    model="claude-opus-5-6",
    max_tokens=16000,
    system=SYSTEM,
    betas=["compact-2026-09-04"],
    messages=older,
    compaction={"type": "summarize"},
)
if summary.stop_reason == "compaction":
    history = [{"role": "assistant", "content": summary.content}, *recent]
```

`client` is `anthropic.Anthropic()`, `SYSTEM` is your system prompt and `KEEP_TURNS` is the number of user-and-reply pairs to retain. The new history starts with the summary as an `assistant` message, followed by `recent`. With any other `stop_reason`, this code leaves `history` as it was.